**Preparing a skill so a review sees everything it needs**

A skill whose `description` says when it applies, and whose details sit in a linked file, loses both pieces in a pull request review. The frontmatter and supporting files are not passed along, and a link or `@file` reference shows up only as a path in plain text or as a placeholder. That is because Code Review in Claude Code takes just the body of a `SKILL.md` included from `REVIEW.md`. Restate the usage conditions there, paste in what scripts or other files contribute, and describe each link's target in words.